**Granted a service an IAM role for Claude Models on Google Cloud (Anthropic managed), meaning it for our "batch-jobs" workspace only. It can reach the other workspaces too. Bug?**

No, that is how access works on this platform. Identity and access management (IAM) roles are granted on your Google Cloud project, not on an individual workspace, so a single grant applies to every workspace the project contains. The workspace is something each request names for itself, in the base URL it calls. Your service reaches another workspace in the same project by naming it there. If the service must not reach certain resources, keep those resources in a separate Google Cloud project.